Birdwatchers jot field notes such as "heron by the footbridge, early", and a sightings app on `claude-haiku-5-5` turns them into records. With `count` mandatory, notes that gave no number sometimes gained one. The developer made it optional, and then "seven geese" was saved with no count at all.

Both symptoms are known in Claude's structured outputs, which fit JSON to a schema. If the input lacks a value and `null` isn't allowed, Claude might make one up. If a property is optional, Claude might skip it even when the input has a value for it.

One pattern addresses both: keep the property in the schema's `required` list, and allow `null` if the input might lack a value. With `count` required and nullable, the heron note has an honest way to say that no number was given, and the field is no longer one to skip.